Hana, a graduate student studying sports motion, is writing a Windows tool that handles unprocessed video frames from coaching sessions. A labmate mentioned that there is a choice about which kind of memory such data uses, and she wants the exact names of the options.

The Zoom Video SDK for Windows expresses that choice as the enum `ZoomVideoSDKRawDataMemoryMode`. The Windows API reference in the partner-built Zoom plugin for Claude (anthropics/knowledge-work-plugins) shows two memory modes for raw data:

```cpp
enum ZoomVideoSDKRawDataMemoryMode {
    ZoomVideoSDKRawDataMemoryModeStack,
    ZoomVideoSDKRawDataMemoryModeHeap
};
```

One value names the stack and the other names the heap, and no third mode is listed. Raw data in this SDK includes `YUVRawDataI420` video frames and `AudioRawData` audio buffers. When she types the constants, Hana leaves out any underscore, since `Stack` and `Heap` attach directly to the enum name.